# How to send traces to a custom collector path with the Anthropic Terraform provider

An `anthropic_beta_telemetry_destination` resource in the Anthropic Terraform provider (public beta) exports spans to an OpenTelemetry collector. Normally the API appends `/v1/traces` to the destination's `endpoint_url`. These steps are for a collector that takes traces on a different path.

**1. Add a `traces` block.** All four of its arguments are optional: `content_mode` (String), `enabled` (Boolean), `endpoint_url` (String) and `max_content_bytes` (Number).

**2. Give `traces.endpoint_url` the full URL.** The API posts traces to this address exactly as written and appends nothing.

```terraform
resource "anthropic_beta_telemetry_destination" "example" {
  endpoint_url = "https://gateway.example.com"
  workspaces   = { all = {} }
  traces = {
    endpoint_url = "https://gateway.example.com/ingest/spans"
    enabled      = true
  }
}
```

**3. Check the URL rules.** Scheme, host and port must match those of the destination's `endpoint_url`, and the length limit is 2,048 characters. The destination's other URL rules apply as well (`https`, a hostname rather than an IP address, port 443 if a port is given, no query string, fragment, or username and password), with one exception: any path is allowed.

**4. Confirm that traces are on.** `traces.enabled` controls whether the destination receives traces. It defaults to true on create and cannot be null. If traces were turned off, deleting the line from the configuration leaves them off; write `enabled = true` explicitly.

**5. Change or drop the path later.** Changing this URL alone keeps the registered request headers. On update, `null` removes the custom URL, and traces then go to the destination's `endpoint_url` plus `/v1/traces`. On create, `null` has the same effect as omitting the argument.